A QA engineer reviewing a colleague's change to a Go library wants to run its test suite, and she asks whether anything else has to be in place first. The library is the Anthropic SDK for Go, in the anthropics/anthropic-sdk-go repository.

There is a prerequisite. According to the repository's CONTRIBUTING.md, most tests require a mock server, a stand-in for the API, set up against the OpenAPI spec. The guide links to steady, at github.com/dgellow/steady, for that purpose. The repository supplies a script for the mock server:

```sh
$ ./scripts/mock
```

A second script runs the tests:

```sh
$ ./scripts/test
```

Since most tests depend on the mock server, she uses `./scripts/mock` to set it up and `./scripts/test` to run the suite.